Appending an organization's UUID to `axt.anthropic.com/` gives the string `axt.anthropic.com/<your organization UUID>`, which stays the same for as long as that organization exists. A verifier can rely on it to identify the single signed log of Access Transparency events that Anthropic keeps for the organization. In the beta Access Transparency transparency log on Claude Platform, this string is called the log's origin.